The writing style rules for plugin skills in Anthropic's create-cowork-plugin component schemas (anthropics/knowledge-work-plugins) set one voice for the frontmatter and another for the body of `SKILL.md`. The frontmatter `description` is third-person, in the form "This skill should be used when...", and puts specific trigger phrases in quotes. The body uses imperative/infinitive form: "Parse the config file," not "You should parse the config file".

```yaml
description: >
  This skill should be used when the user asks to "design an API",
  "create API endpoints", "review API structure", or needs guidance
  on REST API best practices, endpoint naming, or request/response design.
```